Planning Opportunities is the fifth numbered section of the client review prep doc built by the `/pre-meeting` skill in Anthropic's Claude for Financial Advisors plugin. It lists proactive items: rebalancing, tax-loss harvesting, Roth conversion, RMD/QCD planning (required minimum distributions and qualified charitable distributions), 529 funding, beneficiary review and insurance gaps. A household member who is at or approaching an age milestone is also listed there as an opportunity.